**`sandbox.ripgrep` in Claude Code**

`sandbox.ripgrep` overrides the ripgrep binary that Claude Code's sandbox uses. Version 2.1.232 (August 13, 2026) restricted it to user settings, managed settings and `--settings`, so project settings lost the ability to override that binary. The same release made the managed settings approval dialog require approval for server-managed sandbox binary overrides, namely `sandbox.bwrapPath`, `sandbox.socatPath` and `sandbox.ripgrep`.